The project plan for a freight-insurance quoting assistant has one ticket for moving to zero retention on Claude's most capable models: "create a bucket." The developer expects to close the project once the bucket exists.

The plan covers half of Enterprise Frontier Safeguards (EFS), the beta Zero Data Retention offering for eligible organizations. EFS includes two parts, and an organization takes both:

- **Customer-owned storage.** A bucket in the company's cloud account receives Sealed Safety Data: prompts, responses, and model reasoning, encrypted in Anthropic's format.
- **Review by the company's own team.** Anthropic Human Review is always off under EFS, so the company's staff review Safety Cases, the flagged cases that automated safety monitoring finds.

A second ticket is therefore needed, naming the people at the company who will review Safety Cases.